A developer might measure a long system prompt marked with `cache_control`, the block used for prompt caching, and expect the prompt to be cached by that step. It is not: caching on the Claude API occurs only when a message is really created. The marked request is accepted for measurement all the same, and the estimate is computed with no caching logic involved. That is how the token counting endpoint, `/v1/messages/count_tokens`, treats `cache_control` blocks.